Every Friday, a data analyst named Samuel repeats one ritual with his coding assistant. He pastes in the output of a shell command, points at a couple of files, and asks it to think carefully. He would like a single saved shortcut to carry all three parts.

Claude Code 1.0.30 made that possible through custom slash commands, the user-defined commands typed with a leading `/`. The release gave them three abilities. They could run bash output, they could @-mention files (reference them with the `@` sign), and they could enable thinking with thinking keywords.

Each ability covers one part of Samuel's routine: bash output replaces his pasting, @-mentions bring in the files, and a thinking keyword turns on thinking. From 1.0.30, one custom slash command could combine them.